# How to set and read the staleness interval in customer-inquiry-intake

In the Claude for Manufacturing plugin, the `customer-inquiry-intake` skill marks a request for quote (RFQ) as stale when the customer has not answered its open questions within a set interval. This happens in step 7, which folds in answers and handles those that never come. The skill calls that step not optional, stating that silently aging out is the single most common way an RFQ joins the "unbid book", the number that the skill exists to reduce.

**Choose where the interval comes from.** The skill takes the first of these that is available:

1. `MFG_RFQ_STALE_DAYS`.
2. The *RFQ stale after* line in the plant profile.
3. Five business days, which must be stated as the default and not as a plant-set value.

An interval therefore always exists. An unconfigured plant whose inquiries never go stale is the unbid book that the rule is meant to prevent.

**Know which date starts the count.** The clock begins at `questions_sent_at`. Where no send has been recorded, it begins at `received_at` instead, and the skill must say that it did so.

**Expect the check on every run.** Staleness is checked each time `customer-inquiry-intake` or `rfq-to-quote` runs, by reading `stale_after` from the Open work page. A fresh chat can surface stale inquiries even when nothing is attached to it.

**Read the result correctly.** In the skill's words, "Stale is a visibility change, never a status change." A quiet customer is no ground for the skill to cancel, decline, close or no-bid an inquiry. The inquiry remains open, its provisional score and open questions are intact, and the estimator keeps the decision.